For years a greeting card shop coaxed JSON out of its verse generator by starting Claude's reply itself with an opening brace. The developer is now adding a proper schema for Claude Haiku 4.5 and intends to keep the old trick as insurance.

The trick is message prefilling, and it has to go, because prefilling is incompatible with structured outputs on the Claude API. The schema in `output_config.format` takes over its job: a response that finishes normally is valid and parseable. Each object in the schema needs `additionalProperties: false`.

The rest of the shop's setup can stay. Structured outputs work with streaming for the live preview, with the Batches API for seasonal bulk runs, with token counting and with extended thinking. Citations are the other incompatible feature, and combining them with structured outputs returns a 400 error.